The Google Calendar listing in the Claude marketplace describes what Claude can do once a user has connected Google Calendar. According to the listing, Claude can search the user's calendar for events, check the user's availability and find free time slots. It can also create events, update existing ones and respond to invitations. Helping the user prepare for meetings is the last ability that the listing names.